**I'm new to digital banks. How quickly can you open a bunq account, and where does AI come in?**

Anthropic's bunq customer story puts account opening at 5 minutes. It contrasts that with a process that once took days and involved paperwork and branch visits. Claude's role is in onboarding: bunq uses it to automate the verification processes that make the 5-minute opening possible. bunq's Machine Learning Engineering Lead said of new users, "For them, it's not just about speed, it's about freedom. Instead of waiting days or visiting a branch, they're up and running in minutes."